**The session token of the MCP Inspector web client**

The session token is a per-launch credential that the Node server behind the MCP Inspector web client requires on every `/api/*` route. The guard exists because that server can spawn processes on the user's machine. At startup the launcher prints a URL that contains the token. Users should open that printed URL and should not type `localhost:6274` from memory.